**Q: Which piece of Claude Managed Agents decides whose hardware the work happens on? I want it to be ours, and I can't find a setting for that on the agent.**

You are looking at the wrong object. In the Claude Managed Agents beta, the agent covers the model, system prompt, tools, MCP servers and skills. Location is decided by the environment, which is the configuration for where sessions run. A session is one running instance of your agent.

An environment comes in two forms. One is a cloud sandbox that Anthropic manages. The other is a self-hosted sandbox on your own infrastructure. For your goal, configure the environment as a self-hosted sandbox, and sessions started within that environment run on your infrastructure.